**Every `workflow_run_phase_id` I've observed matches an entry in `phases`. Safe to throw an exception if one doesn't?**

Don't throw; fall back to the id. For dynamic workflow runs in Claude Managed Agents (beta), the `workflow_run_phase_id` on `workflow_run.phase_started` is today always the `id` of a phase in the `phases` list that arrived on `workflow_run.created`. That describes current behaviour, and the API doesn't promise that every started phase is listed.

Since the event has no name of its own, look the name up by id and display the id itself on a miss. In Python, with both payloads as dicts:

```python
def phase_name(created, started):
    phase_id = started["workflow_run_phase_id"]
    names = {p["id"]: p["name"] for p in created["phases"]}
    return names.get(phase_id, phase_id)
```